`.apiKey(...)` on the `AnthropicOkHttpClient` builder passes an explicit API key to the Anthropic Java SDK. The resulting `AnthropicClient` calls the Claude API with the key given in that argument. This form is intended only for cases in which a specific key must be injected; the default is `AnthropicOkHttpClient.fromEnv()`, which reads credentials from the environment.

```java
AnthropicClient client = AnthropicOkHttpClient.builder()
    .apiKey("your-api-key")
    .build();
```